Calls to the Files API or the Skills API are throttled by different rules from calls that manage agents, even when one application makes both. On Claude Managed Agents (beta), requests for Agents, Sessions, Vaults and Environments fall under per-organization requests-per-minute limits specific to those endpoints. A developer estimating how fast Files or Skills requests can be sent should look elsewhere, at the Claude API's standard tier-based rate limits.